**Reusing one organization's key for its sibling**

*Two of our organizations are linked under the same parent. I hold a Compliance Access Key created for the first one only. Since they're linked, I figured it could read the second one's Security posture through the Compliance API too.*

It can't. A key for a single organization may name only that organization in `/v1/compliance/organizations/{organization_id}/security_posture`. Naming any linked organization is something a key for the parent organization can do, so use a parent key if one script has to read both.

Whichever key you use, take `organization_id` from the Compliance API's List organizations endpoint. It must be the `uuid` of a linked organization, such as `91012d09-e48b-438e-a489-1bebfd8fa6f9`. Every other value produces a 404.